**Two shapes of `caller`**

The `caller` object, included in every `tool_use` block of a Claude API response, records how the tool was called. It has one shape for traditional tool use and another for programmatic tool calling, in which Claude's code calls the tool from a code execution container (tool version `code_execution_20260120` or later).

A direct call carries only a type:

```json
"caller": { "type": "direct" }
```

A programmatic call carries the code execution type and a `tool_id`, which identifies the code execution run:

```json
"caller": { "type": "code_execution_20260120", "tool_id": "srvtoolu_abc123" }
```